# Code review: a session ID that goes missing on errors (TypeScript Claude Agent SDK)

**Submitted code**

```typescript
import { query } from "@anthropic-ai/claude-agent-sdk";

let sessionId: string | undefined;

for await (const message of query({
  prompt: "Analyze the auth module and suggest how to refactor it to use JWT",
  options: { allowedTools: ["Read", "Glob", "Grep"] }
})) {
  if (message.type === "result" && message.subtype === "success") {
    sessionId = message.session_id;
    console.log(message.result);
  }
}
```

**Comment 1: the assignment is behind the success check.** Resume and fork both need a session ID, the identifier of a stored conversation. The result message (`SDKResultMessage` in TypeScript, `ResultMessage` in Python) carries `session_id` on every result, failed runs included. As written, an error result discards the ID. Assign it as soon as `message.type === "result"`.

**Comment 2: nothing catches the throw.** After yielding an error result, a single-shot `query()` throws (Python's version raises). Without `try`/`catch`, any follow-up query placed below this loop is never reached.

**Comment 3: the variable can still be empty.** A connection failure or a process failure produces no result message, so `sessionId` remains `undefined` even after the first two fixes. Check it before use.

**Revised code**

```typescript
import { query } from "@anthropic-ai/claude-agent-sdk";

let sessionId: string | undefined;

try {
  for await (const message of query({
    prompt: "Analyze the auth module and suggest how to refactor it to use JWT",
    options: { allowedTools: ["Read", "Glob", "Grep"] }
  })) {
    if (message.type === "result") {
      sessionId = message.session_id;
      if (message.subtype === "success") {
        console.log(message.result);
      }
    }
  }
} catch (error) {
  console.error(`Session ended with an error: ${error}`);
}

console.log(`Session ID: ${sessionId}`);
```

With the ID in hand, a later call can set `options: { resume: sessionId }` and the agent carries on with full context from the point where that session stopped.